For a plain explanation of Pinterest analytics, top Pins and trends, the MakeBox for Pinterest plugin for Claude has a dedicated component. The data is read through MakeBox for Pinterest, and the explanation includes no forecasts and promises no results. A user who wants to understand their Pinterest numbers on those terms is served by `pinterest-insights`.